Over a semester, Hannah, a computer science student, tried a dozen Claude Code plugins for different courses. She keeps a rough note of which ones she thinks she still uses, but it's out of date, and she doesn't know which to clear out.

Claude Code points out the candidates for her. The **Installed** tab of the `/plugin` panel has a **Not used recently** header for unused plugins. They matter because such a plugin still adds startup and context cost even though she isn't using it.

To clean up, Hannah runs `/plugin` in a session, presses **Tab** to reach **Installed**, and checks the **Not used recently** header. For each plugin there, she can press **Space** to disable it, or press **Enter** and choose **Uninstall** from its details menu.